**Missing `chat` and `office_agent` in Claude plugin analytics**

*My connector report shows five products, so I assumed the organization analytics `/plugins` endpoint would too. I never see `chat` or `office_agent` there. Am I dropping data?*

No, those two values don't occur on `/plugins`. The `product` dimension, which names the product that produced a row's activity, takes only `cowork`, `claude_code` and `chat_cowork_unified` (Chat and Cowork unified) on that endpoint, because they are the only surfaces with plugin attribution.

The five-value list you remember belongs to the beta Get Connector Usage endpoint for Claude Enterprise, `GET /v1/organizations/analytics/connectors`: `chat`, `claude_code`, `cowork`, `office_agent` and `chat_cowork_unified`. A dashboard that shares one product list across both endpoints should expect just three of those values in plugin data.